A steadily growing object count under one prefix is expected in a customer-owned Amazon S3 bucket for the Enterprise Frontier Safeguards (EFS) beta. Nothing removes those objects automatically: no lifecycle rule from the setup files targets them, and Anthropic's software doesn't delete them. Don't clean them out while any workspace still uses the bucket. The prefix in question is `slab-manifest/`.